**Tool result clearing skips async calls**

Tool result clearing (`clear_tool_uses_20250919`) is a context editing feature of the Claude Messages API. It leaves each async call, meaning a call first answered with `status: "running"`, in place with all its results, whether or not the call has ended. Those results can keep the prompt above an `input_tokens` trigger, which is the default kind. From then on, each new ordinary result can make the feature clear an older one, and every such clearing invalidates the prompt cache. Set `clear_at_least` so that clearing happens in bigger batches.